**The `deny` verdict in srt-proxy**

A `deny` verdict is one of the answers a decider, the separate process that rules on requests, can give `srt-proxy`, the standalone HTTP proxy of Anthropic Sandbox Runtime. It makes the proxy answer the client with the verdict's `status`, which must lie between 400 and 599, along with a `reason` if one is given. Nothing is dialled for a denied request.

```json
{"t":"verdict","id":7,"action":"deny","status":451,"reason":"not here"}
```